Before a web app can show live captions through the Zoom Video SDK for Web, two conditions have to hold: the Zoom account needs live transcription enabled, and the feature needs to be available in the session. These prerequisites open the live transcription guide at `partner-built/zoom-plugin/skills/video-sdk/web/examples/transcription.md` in the anthropics/knowledge-work-plugins repository on GitHub. That file belongs to the video-sdk skill of the Zoom plugin, a partner-built plugin for Claude.